The `extra_headers` argument selects a workspace for one Messages call in the Claude Python SDK by carrying the `anthropic-workspace-id` header:

```python
client = Anthropic()  # reads ANTHROPIC_API_KEY

message = client.messages.create(
    model="claude-opus-5-6",
    max_tokens=1024,
    messages=[{"role": "user", "content": "Hello, Claude"}],
    extra_headers={"anthropic-workspace-id": "wrkspc_01AbCdEfGhJkLmNpQrStUvWx"},
)
```

A Developer API key scoped to the organization needs a workspace named on every Claude API request, and this is the per-call way to do it. With a key scoped to one workspace, the argument can be omitted.